Step 4 of the early reachability audit, stage 2 of the attack-surface-analysis skill in the Claude Security plugin for Claude Code, compares implemented ordering against required ordering. For every message or input type, it takes two states: the earliest at which the implementation processes the input, and the earliest at which the required ordering permits it. The required ordering is the audit's record, per message type, of the first state in which the protocol allows processing. Every gap between the two states is a finding.